An engineer building a chess tutoring app logs each request body sent to the Claude API. The logs show all of Claude's earlier reasoning faithfully included, yet the billed input on each new student question doesn't cover it. He suspects his serializer is losing data.

His code is fine. The app uses Claude Haiku 4.5, whose default is to keep thinking blocks (the blocks holding Claude's reasoning) only for the turn in progress. When the student sends a new question, which is a user message and not a tool result, the API handles the request as though the earlier thinking blocks had never been in it. Including them makes no difference: they don't use the context window and aren't billed.

The same default applies to Claude Sonnet 4.5, Claude Opus 4.1, Claude Opus 4 and Claude Sonnet 4 on platforms that still serve them. Thinking block clearing changes it.